**Q: I have an empty plugin called `my-first-plugin`. How do I give it a slash command that does something in Claude Code?**

Add a skill. In a Claude Code plugin, each skill is its own directory under `skills/` with a `SKILL.md` file in it. Create `my-first-plugin/skills/hello/SKILL.md` with this content:

```markdown
---
name: hello
description: Greet the user with a friendly message
disable-model-invocation: true
---

Greet the user warmly and ask how you can help them today.
```

The block between the `---` lines is the frontmatter, and the text after it is the instructions. The `disable-model-invocation: true` line stops Claude from running the skill on its own. In a session with the plugin loaded, the command joins the plugin name and skill name: `/my-first-plugin:hello`.